**I revoked three Graph permissions from Claude's Microsoft 365 connector and now need just one of them back. How do I re-add only that one?**

Restoring isn't selective. You repeat the manual admin consent step, and that adds back every permission the connector requests, write permissions included. As a Microsoft Entra Global Administrator, visit both URLs with your tenant ID substituted for `{your-tenant-id}`:

```
https://login.microsoftonline.com/{your-tenant-id}/adminconsent?client_id=08ad6f98-a4f8-4635-bb8d-f1a3044760f0
https://login.microsoftonline.com/{your-tenant-id}/adminconsent?client_id=07c030f6-5743-41b7-ba00-0a6e85f37c17
```

The first is for M365 MCP Client for Claude and the second for M365 MCP Server for Claude. Once consent is granted, go back to the Permissions page of M365 MCP Server for Claude at entra.microsoft.com and revoke again the two permissions you still want gone, along with any others that should stay removed.